Makers and developers who want hardware that displays Claude's permission prompts and recent messages must first put the Claude desktop app into developer mode, through **Help → Troubleshooting → Enable Developer Mode**. Outside that mode, the connection to such devices is not available. It also comes with a caveat from Anthropic: it is meant for makers and developers and is not an officially supported product feature. The interface in question is the BLE API documented in the claude-desktop-buddy repository.